Twelve extra points of solved tasks at a 21% premium per success, or a score still above the old default at roughly 30% of the old cost per success: a team leaving Claude Opus 4.8 had both outcomes available from one newer model. Anthropic measured them on its 478-problem SWE-bench Pro coding subset, using customer billing prices and a single Opus 4.8 run at shipped defaults as the reference. The newer model was Claude Opus 5 on the Claude Platform. Its default effort level produced the first result, and `low` effort, the cheaper setting, produced the second.